**Q: A colleague told me the Informatica plugin for Claude is only useful when you already know the table or column name you're after. True?**

Your colleague is mistaken. Two example prompts in the plugin's Claude marketplace listing start from business language and name no table or column. The glossary example reads: "What does 'active subscriber' mean in our business glossary, and which datasets implement it?" It moves from a defined term to the datasets behind it.

The safe-usage example starts from a goal: "I want to build a churn report. Which certified datasets should I use and what usage restrictions apply?" It asks for both suitable datasets and the limits on using them. The plugin works with the enterprise catalog in Informatica Intelligent Data Management Cloud (IDMC), and it requires an IDMC tenant and the Informatica Catalog Discovery connector.